A crossword-construction helper talks to setters on `claude-fable-5-2`. One session was summarized on Monday, Wednesday and Friday, and Claude's reasoning about a tricky corner dates from Tuesday. That turn was left out of the later summaries and is still being sent. Which of the three jobs affect it?

Wednesday's and Friday's do. Under compaction on the Claude API (beta, `compact-2026-09-04`), a thinking block depends on every compaction request run after it was produced, and not merely the newest. To survive two of them, both must have used a model with preserved thinking, the kind that checks earlier thinking against its conversation. Monday's compaction predates the block and doesn't count against it, whichever model ran it.

One way to satisfy the rule is to send each compaction request to the conversation's own model, here `claude-fable-5-2`. The conditions on unchanged kept turns, `system` and `tools` apply as well.